A hobbyist 3D artist has a phone photo of a chair and wants to place that chair in a realistic room, change its look and slide it around. Custom Universe, the third-place project at Anthropic's Claude Opus 4.8 Build Day hackathon in June 2026, does this. It is a real-time engine that turns a single phone photo into an editable, photorealistic 3D scene. The photographed chair becomes a 3D object that can be dropped into a scene, restyled with a text prompt and moved while the rendered image updates in real time. Custom Universe relies on open-source models and algorithms and is free to use, and the team says users can run it on their own GPUs.